**I wrote a little helper that takes an alias like `claude-sonnet-5-6` and tacks a release date on the end, since that felt more precise. Good idea?**

Remove the helper. Of the 18 current Claude models, 17 have no dated full ID in Anthropic's model catalog, and you call them on the Claude API by alias. `claude-sonnet-5-6`, `claude-opus-5-6` and `claude-haiku-5-5` are complete identifiers as written. Adding a date to any of them creates a guessed ID, and guessed or constructed model IDs cause API errors.

The eighteenth model, Claude Haiku 4.5, does have a full ID, `claude-haiku-4-5-20251001`, though its alias `claude-haiku-4-5` is still the recommended form. To see which models the Models API returns, iterate over it in the Python SDK:

```python
[m.id for m in client.models.list()]
```